**Listing versus handling individual units and contacts**

Listing the contacts of a Zoom Contact Center address book requires `contact_center:read:list_address_book_contacts:admin`, and listing address book units requires `contact_center:read:list_address_book_units:admin`. These are distinct from the scopes for individual items. Getting, creating, updating or deleting one contact uses `read`, `write`, `update` or `delete` on `address_book_contact`, and the same four actions apply to a unit through `address_book_unit`, according to the Zoom plugin's granular scopes reference.